When speed and low cost matter more than depth, Claude's Code Review offers a lighter pass. Among the three thoroughness settings that Owners can choose from, this one finishes fastest and has the lowest cost, according to Anthropic's Claude changelog. The setting is the review level called Quick, and the other two levels are Standard and Deep.